**Lab exercise: repair a broken compaction call (Anthropic C# SDK, beta)**

The fragment below is meant to run one conversation turn on `claude-opus-5-6` with compaction, a beta context-management feature of the Claude API. The variable `messages` is the conversation history. Find what is missing before reading the solution.

```csharp
var p = new MessageCreateParams
{
    Model = "claude-opus-5-6",
    MaxTokens = 16000,
    Messages = messages,
};
var resp = await client.Messages.Create(p);
// history: only the reply's text is saved
```

**Solution**

1. *Endpoint.* Compaction is beta, so the call belongs on `client.Beta.Messages.Create`, which returns a `BetaMessage`.
2. *Flag.* `Betas` has to contain `compact-2026-01-12`.
3. *Configuration.* `ContextManagement` takes a `BetaContextManagementConfig`, and its `Edits` list needs a `BetaCompact20260112Edit`.
4. *Outcome check.* A compaction block with null `Content` means that compaction failed. Test for null only, because the content may hold secrets and is never printed.
5. *History.* The entire reply goes back as one assistant turn, each block wrapped from its JSON, which keeps thinking and compaction blocks intact.

```csharp
using System.Linq;
using Anthropic.Models.Beta.Messages;

var p = new MessageCreateParams
{
    Model = "claude-opus-5-6",
    MaxTokens = 16000,
    Betas = ["compact-2026-01-12"],
    ContextManagement = new BetaContextManagementConfig
    {
        Edits = [new BetaCompact20260112Edit()],
    },
    Messages = messages,
};
BetaMessage resp = await client.Beta.Messages.Create(p);

foreach (BetaContentBlock block in resp.Content)
{
    if (block.TryPickCompaction(out BetaCompactionBlock? c) && c.Content is null)
        Console.WriteLine("compaction failed");
}

messages.Add(new BetaAssistantMessageParam { Content = resp.Content.Select(b => new BetaContentBlockParam(b.Json)).ToList() });
```